A translation service that receives chapters of very different lengths may want to measure each message in tokens first and send it to Claude afterward. The Claude API gained that ability on November 1, 2024, and from December 17, 2024, using it called for no beta header. The feature that calculates these counts ahead of time is the Token counting API.